**Where the knowledge in a good Agent Skill comes from**

No single participant supplies everything that an Agent Skill needs. A Skill is a set of instructions, centered on a `SKILL.md` file, that Claude reads when a task makes it relevant. Developing one iteratively draws on several parties.

*The developer* brings domain expertise. In a BigQuery reporting Skill, this means table names, field definitions and rules such as excluding test accounts.

*Claude A*, the instance you author with, identifies agent needs. Claude belongs in the process for two reasons: Claude models can write effective agent instructions, and they can identify what information agents need. The most effective Skill development process therefore involves Claude itself.

*Claude B*, the instance that uses the Skill, reveals gaps through real usage. Its behavior is the evidence you carry back to Claude A, so that refinements follow what was observed and not what was assumed.

*Teammates* widen the range of usage. Sharing the Skill and observing how they work with it helps address gaps in your own usage patterns. Three questions are worth putting to them: whether the Skill activates when expected, whether its instructions are clear, and what is missing.

To measure whether these contributions make the Skill effective, rely on evaluations, which are test scenarios with a rubric of expected behavior. They are the source of truth for Skill effectiveness. A built-in way to run them is not currently available, and developers can build an evaluation system themselves.